`status.type` stuck at `open` calls for action once a full day has gone by since you wrote the response file. The field belongs to the Safety Case file, the JSON investigation request that Anthropic places in your Case bucket under Enterprise Frontier Safeguards (beta). Compare your response file with the validity rules, which cover its path, fields, categories, size, encoding and encryption, then replace it with a corrected version. Don't wait for an error notification, since Anthropic doesn't tell you when a response file is invalid.